A print shop's ordering assistant preflights large poster files, which takes minutes. The owner's developer adds a chat box and appends whatever the customer types straight onto the last entry in `messages`, next to the tool results. The code underneath is Anthropic's sample Python loop for async tools on the Claude Messages API, where slow calls are answered with `status: "running"` and completed later.

The shortcut breaks an assumption of the sample, which sends one user message, at the start:

```python
messages: list[MessageParam] = [{"role": "user", "content": "Run the tests of the api package and tell me what failed."}]
```

Its `add_results` function expects only tool results in the last message, and it rebuilds that message. Customer text placed there isn't accounted for. Accepting more messages means storing the text apart from the results and letting `add_results` build each `user` message, results first and text after.